**Moving external MCP tools into the Python application**

When tools currently served by a separate MCP process should run inside your application instead, the `"calculator"` key in `mcp_servers` stays the same and its value changes. The old value is a dict with `"type": "stdio"`, and the new one is a server object wrapping your imported tool functions. In the Claude Agent SDK for Python, that object comes from `create_sdk_mcp_server`.

```python
from claude_agent_sdk import create_sdk_mcp_server, ClaudeAgentOptions
from my_tools import add, subtract

# Before: separate process
options = ClaudeAgentOptions(mcp_servers={"calculator": {
    "type": "stdio", "command": "python", "args": ["-m", "calculator_server"]}})

# After: in-process
calculator = create_sdk_mcp_server(name="calculator", tools=[add, subtract])
options = ClaudeAgentOptions(mcp_servers={"calculator": calculator})
```